**Worked example: filling a content mandate with Jumpcut's ScriptSense**

Suppose a studio has a very specific content mandate, meaning a requirement for a particular kind of project, and its teams have collected thousands of scripts. Anthropic's case study of Jumpcut describes why such a pile is hard to use. Analyzing one script meticulously takes hours, while hundreds of thousands of screenplays compete each year for the attention of creative executives, agents, managers and talent. Many decision makers give priority to established writers, so most scripts stay unread and novel ideas from new writers are less easily produced.

ScriptSense, the product Jumpcut built and powers with Claude (the case study names Claude 3 Opus), is meant to reduce the hours spent on each script so that teams can deeply consider a more diverse array of projects. The studio's use of it would run as follows.

1. **Upload.** The studio's teams upload their scripts to ScriptSense.
2. **Receive coverage.** Within seconds, ScriptSense produces comprehensive script coverage, a report that includes scene summaries, character breakdowns and similar titles.
3. **Pool the material.** ScriptSense indexes everything uploaded and makes it searchable in a centralized database. The case study says this breaks down silos across large teams.
4. **Search against the mandate.** The studio searches across the thousands of collected scripts, down to the detail of subgenres, settings, themes, type of characters or storylines.

An agent trying to meet a specific mandate can search in the same way across the scripts that the agent's own teams have collected.